Aisha is writing her first embedded Zoom meeting for a coaching app and is unsure in what order the calls belong. Zoom Meeting SDK Web Component View follows four steps. First she creates the client once, not on every render. Next she fetches the container element. Then she awaits `client.init()`, and finally she awaits `client.join()`. A try/catch block around steps two to four reports failures.

```javascript
const client = ZoomMtgEmbedded.createClient(); // step 1, once

async function joinMeeting() {
  try {
    const meetingSDKElement = document.getElementById('meetingSDKElement');
    await client.init({ zoomAppRoot: meetingSDKElement, language: 'en-US' });
    await client.join({ signature, sdkKey, meetingNumber, userName, password, userEmail });
  } catch (error) {
    console.error('Failed to join:', error);
  }
}
```

In this sample the client lives outside `joinMeeting()`, so repeated joins do not recreate it. The `signature` is an SDK JWT from the backend.